# Expired or revoked: two CA states of an MCP tunnel compared

A certificate authority (CA) on a Claude Enterprise MCP tunnel can stop working by expiring or by being revoked. The replacement rules treat the two states differently.

**Expiry is scheduled.** The tunnel stack doesn't renew the CA, and requests fail after it expires. A replacement should be complete before the expiry date, or more than 90 days before it when you supplied a CA and its key.

**An expired CA still takes up a place.** A tunnel is limited to two CAs, and the count covers each entry under **Certificates** that isn't revoked.

**Expiry order picks the install to remove.** Suppose two clusters or first hosts each use one of the two CAs. The install whose CA expired or expires first is removed, after any hosts added to it. It is added again right away if the other CA needs no replacement, and the work ends there. Otherwise it returns only after the procedure's last step, since a new CA would consume the room that the procedure needs.

**A revoked CA isn't reused when the install returns.** You add the cluster or each host without it. Hosts left with no first host need new tokens first, then a Docker Compose host set up with the same tunnel and routes, leaving out **Create a tunnel and its tokens**.

**Revocation edits the procedure.** You still follow the procedure for what you supplied at deployment, with three changes:

- If a connect token leaked, its replacement is deployed before anything else.
- The step of revoking the old CA is skipped.
- A setup token, if the procedure used one, is still revoked by an Owner, and on Helm the `tunnel-setup` Secret is still deleted.